The QuickDesign skill (anthropics/claude-plugins-community) justifies its image-approval pause with a cost comparison. By its figures, a banana edit, meaning an image edit made with Nano Banana, costs about 12-48 credits and takes 30-60 seconds. Seedance reference-to-video (R2V) costs about 400-600 credits and takes 3-5 minutes. The skill says a wrong edit that goes through Seedance costs 50× more than one caught early, and it describes the 30-second pause for visual approval as cheap insurance.